A founder of a logistics company has strong views on her industry, but every AI draft she tries sounds like everyone else's posts. She wonders whether any tool starts from her ideas instead of from a blank prompt.

Pressmaster (Pressmaster.ai), a North American software startup building on the Claude Platform, was designed around that problem. Anthropic's case study says most AI writing tools speed up the wrong step: they produce more text, faster, and for leaders building credibility generic output is worse than none. Pressmaster's bet was that the value lies in the thinking behind the content and never in the writing itself. It therefore uses Claude to draw out what founders and executives think and render it faithfully as thought leadership, meaning published ideas that build credibility, across every channel where a leader needs to appear.